The `tres-erp-rule-suggestions` skill, shipped in the TRES Finance plugin for Claude Code, does not rely on the cost basis mode setting alone. In Step 2 it has Claude cross-check that mode against the organization's chart of accounts. Inventory accounts named after wallets, such as "Wallet 21 - Digital Assets", confirm `by_wallet` mode, where inventory is tracked per wallet. Inventory accounts named after assets, such as "Digital Assets - Bitcoin", confirm `by_asset` mode, where inventory is tracked per asset.